**When exactly is relinking justified?**

*Criteria, please. Claude API, customer access token, 401. I don't want to bother customers needlessly.*

Three conditions justify it, and any one is enough. After a 401 `authentication_error` on a customer's access token in Claude Platform linked billing (a beta feature), link the customer again only when:

1. Their user profile shows as **Unlinked**.
2. You hold no refresh token for that customer.
3. You tried a refresh and it returned `invalid_grant`.

Outside those cases, resend with the customer's newest access token or refresh the OAuth tokens. The 401 by itself says only that the token you sent expired, was replaced by a refresh, or was revoked. Even the word "revoked" in `error.message` isn't grounds to relink, since a refresh revokes the earlier token.